**I've built plenty of click-through prototypes the old way. Why did Anthropic's designers take to the internal version of Claude Design for that job?**

Nate Parrott, who built the prototype, says Anthropic's product designers adopted it immediately for interactive prototypes, and he explains the appeal by contrast. With traditional design tools, a click-through prototype requires mocking up each state of each screen and connecting them by hand. In Claude Design, as he puts it, "you hand Claude your assets and say: make it work." Sharing is simple as well, because every artifact the tool delivers comes with a link that can be passed around the way a doc is shared.